A developer tracks spending for a contract-drafting assistant on the Claude API. The number of tokens written to the prompt cache is higher than he can account for, and the single total gives no hint about which writes produced it.

That total is `usage.cache_creation_input_tokens`. The same response also carries `usage.cache_creation`, which splits the total by TTL, the lifetime of the cache entry:

- `ephemeral_5m_input_tokens`: tokens written with the 5-minute TTL
- `ephemeral_1h_input_tokens`: tokens written with the 1-hour TTL

Recording both fields narrows down unexplained writes. If the surplus falls in the 5-minute bucket and the assistant uses a server tool such as web search, there is a known explanation: when a request already uses caching, such tools automatically add a 5-minute cache write after their results.